**`model`, `name` and `description` in Create Agent**

`model` and `name` are the required body parameters of Create Agent (`POST /v1/agents`), the beta Claude API endpoint for creating agents in Claude Managed Agents. `model` identifies the model that powers the agent. `name` is a human-readable label between 1 and 256 characters long. `description` is optional, states what the agent does, and has a maximum length of 2048 characters. Requests need `managed-agents-2026-04-01` in the `anthropic-beta` header.

```json
{
  "model": "claude-opus-5-5",
  "name": "Test triage agent",
  "description": "Sorts failing tests by likely cause."
}
```